A language-tutoring app keeps small talk light, then asks the model to work harder once the student submits an essay. Thinking is off for the whole chat. The first turns succeed, but the essay turn fails with a 400 `invalid_request_error` from the Claude API in this form:

```text
messages.{i}: output_config.effort '{level}' differs from the '{current}' in effort before it
```

The developer typed that from memory into a bug report. The exact message reads:

```text
messages.{i}: output_config.effort '{level}' differs from the '{current}' in effect before it; effort cannot change when thinking is disabled on this model. Use effort '{current}', or enable thinking.
```

The cause is a per-message effort change, meaning a new effort level set partway through the conversation. The error appears when that change sets another level while thinking is off, whether through `"disabled"` or `"between_tools"`. Removing the change or using adaptive thinking resolves it.